**Visibility of the async call reference**

The short reference that the Claude API assigns to each async tool call is meant only for Claude, yet it isn't hidden. An async call is one answered with `status: "running"` and given its result later, and the reference comes from text that the API adds to results. It can show up in Claude's responses or in its thinking. Whoever can read those, including the application's users, can see it. The reference does not prove that a result is real.